A QA tester at a travel startup needs mock data for a screen that shows the Slack channels a Claude Tag Bundle is attached to. Her hand-written fixture uses made-up field names, and the parser under test rejects it.

She can model the fixture on the example 200 response of List Bundle Targets, the beta Claude API endpoint at `GET /v1/organizations/claude_tag/bundles/{bundle_id}/targets`. A Bundle Target is an organization-owned Slack channel or workspace that a Bundle is attached to. The example entry, an item of the `data` array, is a channel:

```json
{
  "id": "id",
  "created_at": "2019-12-27T18:11:19.117Z",
  "slack_channel_id": "slack_channel_id",
  "type": "slack_channel"
}
```

It has four fields: `id`, the timestamp `created_at`, `slack_channel_id`, and `type` with the value `"slack_channel"`. This sample covers a channel only and doesn't show what a workspace entry looks like.